Wanting a quiet test, Rosa sent `@Claude` a direct message in Slack asking it to read from the orders API she had just connected. Claude reported HTTP 403 with a reason beginning `request blocked: federated connections work only in agent sessions`.

That reason points at where she asked. A direct message with `@Claude` is a personal session, which runs under a person's own account, and Claude Tag's federated connections, including her authorization server connection, work only in agent sessions. Rosa should open a Slack channel where the connection applies, start a new thread, and request a small read:

```text
@Claude call GET /openapi.json on https://api.example.com and tell me what the API offers.
```

She can then look in her authorization server's logs for the JWT bearer grant and in the API's logs for the request.